**Our proxy never sees the settings checksum header from Claude Code. We're on v2.1.327 and I assumed it's sent automatically. What's missing?**

The version is sufficient, since `x-claude-code-managed-settings-checksum` needs Claude Code v2.1.327 or later, but your setup also needs an opt-in. When requests go to a custom `ANTHROPIC_BASE_URL`, or to the proxy in front of a Claude apps gateway (Anthropic's self-hosted gateway), you receive the header by setting `CLAUDE_CODE_GATEWAY_HINT_HEADERS=1`. Where you set it matters: put it in an admin source of managed settings.

After that, the header carries a `sha256:` hash of the managed settings each session loaded, which helps you spot out-of-date machines. Treat that value as sensitive and don't rely on it as a security control.